Building confidence in an AI coding agent begins with small jobs: error handling for one API endpoint, a refactor of one complex component, or tests for code that has no coverage yet. Larger operations, such as cross-cutting refactors and architectural improvements, come later, after firsthand experience. Anthropic lays out this progression for developers new to Claude Code in its claude.com article on the benefits of transitioning to agentic coding.